**Appending a user message without an assistant reply**

Sometimes a host wants to add a user message to a session without prompting an assistant turn. The Claude Agent SDK for TypeScript gained an optional field for this in release 0.2.110, and the same release stopped such messages from incorrectly setting off `UserPromptSubmit` hooks, prompt suggestions and automatic titling. On an `SDKUserMessage`, the field is written as:

```ts
shouldQuery: false
```